**SDK version for `app.registerTool`**

`app.registerTool` requires version 1.7.0 or later of `@modelcontextprotocol/ext-apps`, the MCP Apps SDK package. The function is called in the script of a view, which is one rendered instance of an MCP App's UI in Claude. It registers an app tool, letting Claude change what the app shows while the user has it open. A project on an earlier version of the package needs to upgrade before calling it.